**Q: People describe Managed Agents sessions as "stateful." What does that mean for data retention when I define an outcome?**

It means the session is a stored resource: its transcript persists until you delete it. An outcome, which tells the agent what a finished result looks like and has a grader check the work against a rubric, runs inside such a session. For zero data retention (ZDR), outcomes in Claude Managed Agents have the status "Not eligible." One exception exists, namely self-hosted Managed Agents under Legacy ZDR. Outside that arrangement, treat outcome sessions as not covered by ZDR, and expect each transcript to remain until you remove it yourself. Outcomes are a beta feature that requires the `managed-agents-2026-04-01` header.